An analyst building a usage dashboard from proxy logs wants to know which Claude requests will carry the label her infrastructure team attached. She also wonders whether a request that bounced from a first provider to a backup arrives with both labels.

In the Claude apps gateway, that label is set in an upstream's `headers:` map in `gateway.yaml` (Claude Code v2.1.277 or later on every replica). The gateway attaches those headers to `/v1/messages` requests on any provider, whether streaming or not. It also attaches them to `/v1/messages/count_tokens`, except when the provider is `bedrock`.

Failover doesn't stack labels. When a request moves on from one upstream to another, it carries only the `headers:` of the upstream now receiving it. If her primary sets `x-source: primary` and her backup sets `x-source: backup`, a failed-over request reaches the backup with `x-source: backup` alone.